**Q: In what order do approvals come before a device study can start, as laid out by Anthropic's clinical-trial-protocol skill?**

The order depends on the device's risk category. In its Section 10.6 guidance, the skill (in the anthropics/healthcare GitHub repository) describes two paths.

For a Significant Risk (SR) device, the investigational device exemption (IDE) goes to the FDA first, for a 30-day review. Approval from the institutional review board (IRB) follows, and then the study begins.

A Non-Significant Risk (NSR) device has a shorter path. The study begins after IRB approval with an NSR determination, and the FDA submission and 30-day review are not part of that sequence.